A woman who runs a six-person landscaping firm has heard that government agencies and foundations pay for the kind of work she does. She has no idea where such openings are posted, and the one listing site she tried buried her in hundreds of irrelevant notices.

Anthropic's Small Business plugin addresses both problems in its grant-rfp-writer skill. The plugin lives in the GitHub repository anthropics/knowledge-work-plugins, and the skill includes a reference file named `opportunity_sources.md`. That file covers where opportunities live, under federal contracting and under grants, and how to filter a daily feed down to the few worth reading. It also describes a pipeline record for tracking opportunities and how often to check each kind of feed. To install the plugin in Claude Code, she would run:

```bash
claude plugin marketplace add anthropics/knowledge-work-plugins
claude plugin install small-business@knowledge-work-plugins
```